**Q: For a Foundry Claude deployment hosted on Azure, does anything at all get stored outside Azure?**

Yes, operational data does. For Claude deployments in Microsoft Foundry that use the Hosted on Azure option, operational data that contains no prompts or completions is stored on Anthropic's systems outside Azure. Examples are safety classifier scores, identifiers, and usage and billing data.

Conversation content follows a different path. Anthropic processes prompts and completions on Azure infrastructure and stores retained content there, including content flagged by its safety systems for review. If you are mapping data flows for Claude Desktop on third-party (3P) mode with Foundry as the provider, record both locations: Azure for content, and Anthropic's systems for operational data.